Message thread expiry is decided by the Claude Messages API, and developers cannot set it. A message thread is the beta, best-effort server copy of a conversation. Each stored response causes the API to choose how long the thread is kept. Expect expiry 5 minutes after the last response stored. A longer period is possible, capped at 1 hour and liable to vary between responses, but it isn't something to depend on. A thread might also end before the 5 minutes have passed.